**Copying or dropping selected text in fullscreen mode**

Text selected in a Claude Code conversation under fullscreen rendering goes to the clipboard with Ctrl+Shift+C or Cmd+C, which run `selection:copy`. The action that removes the current selection, `selection:clear`, needs v2.1.234 or newer and comes unbound. Both sit in the `Scroll` context. The following `~/.claude/keybindings.json` entry gives the clearing action an example key:

```json
{
  "bindings": [
    {
      "context": "Scroll",
      "bindings": {
        "ctrl+shift+x": "selection:clear"
      }
    }
  ]
}
```